An eval set is, according to Anthropic, the first step in migrating from a multi-agent system to a single agent loop, because it helps determine whether a subagent should be folded into the main loop. The structure Anthropic reports having seen work has two layers. A central team owns one shared end-to-end set, and each team that owns a skill ships a smaller eval set along with that skill. The set can begin small: Anthropic's article "Building agents: When to fold subagents into your main agent loop" says even 10 golden examples are enough to start.